**Fetch information or perform an action: which MCP feature fits**

When adding a capability to a Model Context Protocol (MCP) server, one question settles which feature to use: does the client need to get information, or does it need something done? If an action has to be performed, the capability belongs in a tool. If the client only needs data, for example the text of a file such as `report.pdf`, it belongs in a resource, the MCP feature built for exposing data to clients.